**Checking a saved copy against the original**

An operations engineer saved the text of a Claude project document to disk and wonders whether the file is an exact copy. The Claude Compliance API gives him a value to compare: `md5` in the `DocumentMetadataResponse` object, returned by `GET /v1/compliance/apps/projects/documents/{document_id}/metadata`. It is the MD5 hash of the document content, computed on the UTF-8 encoded text and written in lowercase hex. It matches the `content` field returned by the sibling content endpoint, the same path without `/metadata`.

To compare, he encodes his text as UTF-8 and hashes it the same way. Here `text` is his saved `content` and `meta` is the parsed metadata:

```python
import hashlib

digest = hashlib.md5(text.encode("utf-8")).hexdigest()
same = digest == meta["md5"]
```